An engineer's rating, such as "Machinability 3 of 5, J. Okafor", can stand in a trade-study matrix as legitimate input. What removes its legitimacy is presenting it as if analysis had produced it. The remedy is a plain label: a score that rests on engineering judgment is declared to be judgment. Claude is told to draw this line between labeled judgment and judgment passed off as analysis by the trade-study-report skill of Anthropic's Claude for Manufacturing plugin.